**Won't non-strict tools produce garbage arguments?**

*We have dozens of tools on `claude-opus-5-6`, every one marked strict, and we've hit the complexity limits. I'm nervous about turning strict off anywhere.*

Turning it off selectively is the recommended first step. With many tools, reserve strict tool use (`strict: true`) for the ones where schema violations cause real problems, and rely on Claude's natural adherence to the schema for simpler tools. A tool that writes records to your database might stay strict, while a lookup that takes a single search string might not need it.

If many tools on `claude-opus-5-6` still need strict mode after that, simplify their nested structures next, then consider splitting the strict tools across separate requests or subagents in the Claude API.